Forty thousand old catalog records need subject tags, and a university library's developer plans to hand them to Claude as one bulk job. The workspace has library-owned storage and zero retention, and the developer expects the bulk job to be treated like ordinary requests.

It won't be. The workspace uses Enterprise Frontier Safeguards (EFS), a beta offering, and EFS supports the Batch API only partly. Some organizations can't use the Batch API in an EFS workspace at all. Where it is available, batches aren't eligible for Zero Data Retention (ZDR): Anthropic stores a batch's prompts and responses outside the customer's bucket for up to 29 days. The library's team also couldn't review those batch requests.

In either case, the alternative is to send each record on its own through the Messages API, which EFS covers in a workspace configured for it.